**Q: Headers for the Compliance API file delete call?**

Two headers are listed for the Delete file endpoint of the Claude API's Compliance API, `DELETE /v1/compliance/apps/chats/files/{claude_file_id}`:

- `anthropic-version` is a string. It is not marked optional, so include it.
- `x-api-key` is a string that is marked optional.

In curl, the version header looks like this:

```bash
-H 'anthropic-version: 2026-10-21'
```

Of the two, then, only `x-api-key` can be left off. Anthropic's example request does leave it off and sends `Authorization: Bearer $ANTHROPIC_COMPLIANCE_API_KEY` instead. Remember while testing headers that a successful call permanently deletes the file, and the deletion cannot be undone.